**`GET /api/v1/rules/history`**

This Grafana endpoint returns the state-change history of alert rules. Its time bounds, `from` and `to`, are given in unix seconds, a point worth checking because Grafana endpoints do not share one time unit. It also accepts `ruleUID` and parameters of the form `labels_<name>`. The grafana-api skill in the `grafana` plugin of `anthropics/claude-tag-plugins` lists it among the read-only alert rule state endpoints.

```
GET /api/v1/rules/history
Params: from, to (unix s), ruleUID, labels_<name>
```